**Replacing hand-built thread URLs with SDK methods**

Somewhere in a crossword publisher's Python codebase sits a helper module that glues session ids and thread ids into URLs. It lets editors peek at the clue-writing and fact-finding subagents of a Claude Managed Agents (beta) session, and it breaks whenever someone swaps the two ids.

The Python SDK already covers this under `client.beta.sessions.threads`. A thread is the isolated event stream in which one agent of the session runs, and five methods handle it:

```python
threads = client.beta.sessions.threads
threads.list(session_id)
threads.retrieve(thread_id, session_id=session_id)
threads.archive(thread_id, session_id=session_id)
threads.events.list(thread_id, session_id=session_id)
threads.events.stream(thread_id, session_id=session_id)
```

Only `.list` takes the session id as its first argument. The other four take the thread id first and receive the session as the `session_id` keyword. Event methods live one level down, under `.events`. The `managed-agents-2026-04-01` beta header is set automatically on all of these calls.